Deployment, clients, complexity and real-time support are the four criteria for picking an MCP server transport. A need for remote deployment, multiple clients or real-time behavior matches streamable HTTP, whose complexity is medium. A local deployment with a single client matches stdio, which has low complexity and is not real-time. These ratings come from the transport selection table in `mcp_best_practices.md`, part of the mcp-builder skill in Anthropic's anthropics/skills GitHub repository.